**Downloading files from a Zoom data request**

Listing the downloadable files for an export data request and getting the download link for a data access request file are separate Zoom API endpoints, but they do not need separate granular OAuth scopes. The Data Requests table in `granular-scopes.md`, the scopes reference of the partner-built Zoom plugin in Anthropic's knowledge-work-plugins repository, assigns the same scope to both calls. That shared scope is `data_request:read:download:admin`.